# Runbook: triaging a failed unattended Claude Code run

Use this when a Claude Code job ran with `CLAUDE_CODE_RETRY_WATCHDOG` set to `1`, the setting that keeps retrying `429` and `529` capacity errors, and still stopped on an API error. The aim is to decide whether the cause lies with the account or with the provider.

**1. Check for exhausted usage credits.** On v2.1.239 or later, the watchdog abandons a request outside fast mode when credits have run out. The response that triggers this is an out-of-credits `429` that comes with no `anthropic-ratelimit-unified-overage-status` or `anthropic-ratelimit-unified-representative-claim` header.

**2. Check the errors that can start on your side.** "Auto mode cannot determine the safety of an action" and "Agent terminated early due to an API error" may have local causes. Examples are an Amazon Bedrock account unable to invoke the classifier model and a subagent that hit a usage limit.

**3. For most other server errors, look to the inference provider.** That is Anthropic's service when the job uses the Anthropic API. For Amazon Bedrock, Google Cloud's Agent Platform, Microsoft Foundry or a custom gateway, it is the service behind that endpoint.

**4. For `API Error: 500 Internal server error`, recover in order.**

* Look for an active incident at status.claude.com, or on the provider status page that the message names.
* Wait a minute and resend. In a conversation that is still open, `try again` suffices, since the original message remains there.
* If no incident is posted and the error persists, run `/feedback` so that Anthropic can investigate using the request details.